# Test plan for a client that uses server-side fallback

This plan lists mocked responses for a client that requests `claude-fable-5` with `claude-opus-4-8` as its fallback. Server-side fallback retries refused requests on another model and is in beta (`server-side-fallback-2026-07-01`) on the Claude API and on Claude Models on Google Cloud (Anthropic managed).

**Case A: overloaded fallback model.** Mock a refusal whose `stop_details.recommended_model` is `claude-opus-4-8`. Don't mock a 529 or a 429 for this case, because the API withholds those errors of the fallback model and returns the earlier model's refusal.

**Case B: failure after the handover.** Mock a server error. An error of this kind that arises after the fallback attempt has begun is passed on, so the client's handling for direct requests should apply.

**Case C: refusal with nothing recommended.** Mock a refusal with `recommended_model` set to `null`, and assert that the client doesn't treat the value as a model ID. One fixture stands for five causes: a declined compaction summary, a stream with a tool-use block still open, an excluded refusal category, a category for which default routing has no model, and a workspace rate limit of 0 on the fallback model.

**Case D: stream served by sticky routing.** Sticky routing sends later turns of a conversation directly to the fallback model that answered before. Mock a `message_start` that names `claude-opus-4-8`, with no `fallback` block afterward, since the routing takes effect ahead of the stream. Assert that the client accepts a model name that differs from the requested one.

**Case E: message thread.** Mock a thread response in which a listed model never ran. The API might skip a fallback model on a thread, so the client shouldn't assume that each listed model was attempted.